**Matching what users see to what the conversation holds**

A rendered transcript drifts out of step with the real conversation if it keeps a fragment that the API has dropped. After a refusal on a Claude API request using the Resumable Messages beta, the unfinished fragment has no future in the turn. Server-side fallback retains the refusing model's finished blocks in `content` and omits the partial one. A client-driven retry with the resumption token never shows the partial one to the second model. In both cases the app takes this incomplete block off the screen.